**Code review: a beta header table for AWS refusal retries (Python)**

The pull request below belongs to a service that writes its own retry when Claude refuses a Messages API request. The retry uses fallback credit, where the refusal returns a `fallback_credit_token` and a retry on another model that carries it is billed as if the conversation had been on that model from the start.

```python
FALLBACK_BETA = {
    "claude_platform_on_aws": "server-side-fallback-2026-07-01",
    "bedrock": "server-side-fallback-2026-07-01",
    "bedrock_runtime": "server-side-fallback-2026-07-01",
}
```

**Comment 1: keep the table.** Fallback credit is in beta, so a beta header is required. Beta headers open up experimental features and new model capabilities ahead of their arrival in the standard API. Make sure the value goes out on the first request as well as on the retry.

**Comment 2: the first row is fine.** Claude Platform on AWS takes `server-side-fallback-2026-07-01` or `server-side-fallback-2026-06-01` for fallback credit, in addition to the two `fallback-credit` headers.

**Comment 3: change rows two and three.** The AWS offerings don't share one list. Amazon Bedrock and Amazon Bedrock (bedrock-runtime) need `fallback-credit-2026-07-01` or `fallback-credit-2026-06-01`, and neither `server-side-fallback` header is an option there. Claude Models on Google Cloud (Google managed) has the same two-header list, in case we add it later.

**Comment 4: one value can cover every row.** Both `fallback-credit` headers are accepted wherever the feature is supported: the Claude API, Claude Platform on AWS, both Bedrock offerings, both Google Cloud offerings and Microsoft Foundry.

```python
FALLBACK_BETA = {
    "claude_platform_on_aws": "fallback-credit-2026-07-01",
    "bedrock": "fallback-credit-2026-07-01",
    "bedrock_runtime": "fallback-credit-2026-07-01",
}
```